**Errors added in Anthropic Go SDK 2.20.0**

Version 2.20.0 of the Anthropic Go SDK (2026-12-09) added these errors:

- `inference_geo_required`, on messages
- `baa_confirmation_required`, on workspace create and update
- `compliance_api_in_use`, on compliance settings updates
- `linked_billing_required`
- `media_download_failed` and `media_processing_failed`

The release also added error codes for JSON value and document text limits, plus session error types for images and documents that an agent went on without.